**Will a check for `source.client == "mobile"` catch every phone user?**

*I wrote that condition in our Inference hooks server and assumed it was complete.*

It has gaps. In Inference hooks, a Claude Enterprise feature, `source.client` describes the kind of app, yet it can be `null` or absent for any app, mobile ones included. Connection tests, scripts, and scheduled runs can lack it too. Your AI security server needs a default policy for that case, and unfamiliar new values should be handled as `null`. In Python, with `frame` as the parsed body:

```python
client = frame["source"].get("client")
if client not in ("mobile", "desktop", "web", "cli", "ide"):
    client = None  # use the default policy
```

Also, someone steering a computer session from a phone can appear with the computer's value, such as `"cli"`.